None of the plating quotes that came back suit a procurement analyst, and he wants to go out to the market again. A colleague on another part wants to divide the work between two vendors. Both need their outcome recorded accurately.

Anthropic's claude-for-manufacturing plugin handles these cases in the selection record, which the `supplier-quote-request` skill writes when a buyer states a decision about a set of supplier bids. Its `decision` field is required and is an enum with exactly four values: `award`, `split_award`, `no_award` and `rebid`.

The analyst's event is recorded like this:

```yaml
decision: rebid
```

His colleague's division of the work is recorded as `split_award`. A single winner is `award`, and a decision to award nobody is `no_award`. A list of winning bids, `awarded`, is required only for `award` and `split_award`.